Preparing for a renewal, putting together a QBR deck, looking at pipeline coverage and following up after a meeting are examples of sales work that Claude can handle with skills that Salesforce built. There are 37 of these sales skills, and they ship together in the Salesforce in Claude plugin. An organization gets them by joining the plugin's beta, which requires a paid Claude plan and approval from Salesforce.